**I've been hand-writing a plist for Claude Desktop on third-party (3P) and keep second-guessing my values. Is there an easier way to build the config?**

For most settings there is. Claude Desktop on 3P has an in-app configuration window, which you open from **Developer → Configure Third-Party Inference…**. The window validates the values you enter and shows the requirements for each provider. When you're done, it exports directly to a `.mobileconfig` file or a `.reg` file.

Writing an MDM profile, registry policy, or bootstrap response by hand is still possible. If you go that way, start by learning where the app reads configuration on each platform.